**Save changes** opens a dialog box before anything is saved when you edit a live Linked billing app's name or homepage (**Appearance** tab) or redirect URIs (**Settings** tab) in the Claude Console. The dialog box may display **Prove your domain** and name one or more domains. Handle them one at a time: add the DNS TXT record, click **Check**, wait for **Proven**, and click **Next domain** or **Continue**. Then click **Save and send**, which saves the edit and submits it for review. Linked billing belongs to the Claude Platform OAuth beta.